Anthropic's forward deployed engineering (FDE) team traces the repeated setbacks in enterprise agent projects to mismatched expectations. Stakeholder groups across an organization often differ on what the agent needs to do and on what evidence they require before it goes live, so problems tend to surface late. The team names three examples: gaps in data access, a moving acceptance bar, and a first security review held the week before go-live. According to the team, a repeatable playbook lets a working team anticipate those steps and keep momentum toward production.